Zoom OAuth error 4741 has the message "The token has been revoked." The OAuth error reference in the Zoom plugin for Claude ties it to performing multiple authorizations: the last token issued is considered valid, and the previous ones are invalidated. To clear the error, make sure the integration is using the latest valid authorization token.